A quality engineer at a machine shop writes up defects one at a time, as inspectors bring them in. On Friday she wants a single list of every corrective action still open, but each write-up session only ever dealt with its own case.

Claude for Manufacturing, a reference-implementation plugin in the anthropics/claude-plugins-official repository, answers this with the Quality Register, a live dashboard that is updated in place. It exists because a single skill run knows just one NCR (a nonconformance report), while a list of open corrective actions needs the others too. Each NCR or 8D (structured problem-solving report) run writes its own row to the `ncrs` collection and then rebuilds the page from every row there. Rows are keyed `<site>_<ncr_ref>`, for example `Fairview_NCR-2026-0141`, so a re-run overwrites its row and adds no duplicate. The skills `ncr-writeup` and `root-cause-capa` publish it.